**A channel that your code never created appears in Claude Tag**

An unfamiliar Slack channel in a Claude Tag API list may have got there without any API call. Someone could have added Claude to it in Slack, which usually counts as Claude's first use, or a person could have configured it in claude.ai. Your own code is the third possible origin, through a request to Set Up Slack Channel carrying Slack's workspace and channel IDs. All three count as channel setup. The API, still in beta, is restricted to Claude Enterprise organizations.